# The Organization MCP Tunnels Endpoints in the Claude API

The Claude API reference documents a group of endpoints called MCP Tunnels in its beta organization section. Every path in the group begins with `/v1/organizations/tunnels`. There are nine endpoints: five work on tunnels and tunnel tokens, and four work on tunnel certificates. All nine are marked Deprecated. This passage covers the first five.

Two of these endpoints use the GET method. List Tunnels is called on the base path with nothing appended. Get Tunnel adds one path segment, `{tunnel_id}`, a placeholder for the identifier of a particular tunnel.

```
GET /v1/organizations/tunnels
GET /v1/organizations/tunnels/{tunnel_id}
```

The remaining three use POST, and each places an action name after the tunnel identifier. Archive Tunnel ends in `archive`. The two token operations, Reveal Tunnel Token and Rotate Tunnel Token, end in `reveal_token` and `rotate_token`, each written with an underscore.

```
POST /v1/organizations/tunnels/{tunnel_id}/archive
POST /v1/organizations/tunnels/{tunnel_id}/reveal_token
POST /v1/organizations/tunnels/{tunnel_id}/rotate_token
```

The method for Reveal Tunnel Token is easy to misremember. Its name might suggest a GET request like Get Tunnel, but it is a POST, the same as Rotate Tunnel Token. Archiving is likewise a POST to a dedicated `archive` path under the tunnel.

The Deprecated label does not depend on the method. It applies to the two GET endpoints for listing and getting tunnels just as it applies to the three POST endpoints for archiving a tunnel, revealing its token and rotating its token.